**Worked example: checking a config file against the Claude Managed Agents model list**

An internal tool lets engineers pick a model for agents they run on Claude Managed Agents (beta), Anthropic's managed agent harness. To catch typos early, the maintainer records the 20 supported identifiers in plain Python and tests each choice against them:

```python
SUPPORTED = {
    "fable": ["claude-fable-5-2", "claude-fable-5-1", "claude-fable-5"],
    "mythos": ["claude-mythos-5-2", "claude-mythos-5-1",
               "claude-mythos-5", "claude-mythos-preview"],
    "opus": ["claude-opus-5-6", "claude-opus-5-5", "claude-opus-5",
             "claude-opus-4-8", "claude-opus-4-7", "claude-opus-4-6",
             "claude-opus-4-5-20251101"],
    "sonnet": ["claude-sonnet-5-6", "claude-sonnet-5-5",
               "claude-sonnet-5", "claude-sonnet-4-6"],
    "haiku": ["claude-haiku-5-5", "claude-haiku-4-5-20251001"],
}

def is_listed(model):
    return any(model in ids for ids in SUPPORTED.values())
```

Four entries from the config file go through the function.

- `claude-sonnet-4-6` passes. It is the only 4-series Sonnet model on the list, next to three 5-series ones.
- `claude-mythos-preview` passes. It is one of four Mythos identifiers.
- `claude-opus-4-5` fails the exact match. The listed identifier carries a date: `claude-opus-4-5-20251101`.
- `claude-haiku-5` fails. The two Haiku choices are `claude-haiku-5-5` and `claude-haiku-4-5-20251001`.

The maintainer corrects the two failing lines by copying identifiers from the dictionary.

A passing result says only that the model is on the supported list. It does not describe how Managed Agents behaves on a given platform. Apart from the Claude API, the service is offered in beta on Amazon Bedrock, Claude Platform on AWS and Claude Models on Google Cloud (Anthropic managed), and some features and session behavior there are different from the Claude API. The maintainer therefore adds a note beside the tool's platform setting that tells engineers to review those differences for the platform they deploy on.